# How to collect contact details with an MCP elicitation form

This procedure builds the parameters for a form-mode `elicitation/create` request under the Model Context Protocol (MCP) specification 2026-07-28. An MCP server uses such a request to ask the user for non-sensitive information through a form in the client.

1. **Start the schema.** The `requestedSchema` object uses a restricted subset of JSON Schema. Set `type` to `"object"` and add a `properties` map. A `required` array of strings and a `$schema` string are optional additions.
2. **Keep every field at the top level.** Nesting is not permitted, so each property is a `PrimitiveSchemaDefinition`, meaning a string, number, boolean or enum definition.
3. **Mark the email field.** A string property can carry a `format`, chosen from exactly four values: `"uri"`, `"email"`, `"date"` and `"date-time"`.
4. **Bound the age field.** A `NumberSchema` needs a `type` of `"number"` or `"integer"`. It can also set `minimum`, `maximum`, `default`, `title` and `description`.
5. **List the mandatory fields** in `required`.

```json
{
  "mode": "form",
  "message": "Please provide your contact information",
  "requestedSchema": {
    "type": "object",
    "properties": {
      "name": { "type": "string", "description": "Your full name" },
      "email": {
        "type": "string",
        "format": "email",
        "description": "Your email address"
      },
      "age": { "type": "number", "minimum": 18, "description": "Your age" }
    },
    "required": ["name", "email"]
  }
}
```

In this form, `name` and `email` are mandatory. The `age` property is absent from `required`, which makes it optional, and its schema declares a minimum of 18.